Photographers watch a status line while an agent sorts and renames their shoots. On Claude Opus 5.5, brief notes such as "Grouping by date" appear, but the line stays blank at moments when the agent would be expected to explain itself at length.

The app runs on Claude Managed Agents (beta) and fills the status line from `agent.message` events. On some models, including Claude Opus 5.5, longer text that the agent writes between tool calls might not reach the client. An `agent.thinking` event arrives in place of the `agent.message` event, and it has no text to display.

The remedy is in the prompt: tell the agent to keep each progress update to a short sentence. The system prompt might say, "Between tool calls, describe your next step in one short sentence." Any app that shows these updates should check them before moving its agent to a new model.